**How many role permissions one response can hold**

Up to 500 results come back when a client lists a role's permissions through the Claude API without specifying a size. That ceiling can be lowered as far as 1 or raised as high as 1000, but no further. The setting that controls it on the List Compliance Role Permissions endpoint (`GET /v1/compliance/organizations/{org_uuid}/roles/{role_id}/permissions`) is the optional query parameter `limit`, which takes a number and acts as a maximum on the results returned.